Billing errors in linked billing (beta) occur when Anthropic can't bill a platform's customer; the request is refused and the platform isn't billed for it. A 402 error means that the customer has reached its spend limit or can't currently be billed, for example because it's out of credits or suspended. The customer has to act, by checking limits and billing in the Claude Console. A 403 error covers any other reason the customer can't be billed. A 503 error may appear when Anthropic can't confirm right now whether billing is possible; retry with backoff and don't show the customer an error.